# Code review: a prompt change with no cache test (Claude API, Python)

**The change.** A Python service uses Claude prompt caching, which reuses a byte-identical prompt prefix up to a `cache_control` breakpoint. A pull request adds a dynamic field to the system prompt:

```python
system = [{
    "type": "text",
    "text": f"Current time: {now}\n{SHARED_PROMPT}",
    "cache_control": {"type": "ephemeral"},
}]
```

**Comment 1: passing requests prove nothing about caching.** The timestamp alters the prefix on each call, so each call misses the cache. The API raises no error for this. Responses arrive as usual and the bill rises, which makes it the costliest kind of caching failure in production. Only the response's `usage` fields establish whether caching works. Remove the timestamp or move it to the very end of the prompt.

**Comment 2: this is how caching usually breaks.** The first implementation tends to be correct, and a later edit to prompt assembly undoes it. Besides a new dynamic system prompt field, common culprits are a feature that rewrites history and a tool list whose contents or order stopped being deterministic. Such a regression can last months before anyone notices.

**Comment 3: add a permanent check.** Confirming cache hits once at setup does not protect against later edits, so they need checking whenever this code changes. In the Python SDK, the number of tokens served from cache is `response.usage.cache_read_input_tokens`. An integration test can send the same input twice through the real assembly code:

```python
def test_second_request_reads_cache():
    # build_and_send is this service's own function: it assembles
    # the prompt, calls the Claude API and returns the response
    build_and_send("same question")
    response = build_and_send("same question")
    assert response.usage.cache_read_input_tokens > 0
```

Monitoring the `usage` fields in production also counts as a standing check.